**Q: Our admin disabled a model for our Enterprise org, but it's still in my Claude Code picker, and choosing it fails. Bug?**

Check your Claude Code CLI version first. Claude Enterprise model access settings, which determine the models and effort levels you're allowed, apply in Claude Code with CLI version 2.1.199 or later. On earlier CLI versions, disabled models and effort levels still show up in the picker, but requests that use them are rejected. Seeing the model listed on an older version doesn't mean you have access to it. On 2.1.199 or later, the picker shows only the models you can access.